Dana runs a small dental practice, and the previous office manager set up several automated assistants in GoHighLevel to answer chats and phone calls. She doesn't know what they tell patients, and she doesn't want a new one talking to anyone until she has agreed to it.

AI Agents for GoHighLevel, a MakeBox plugin listed in the Claude plugin marketplace, is built for this. It lets her see what her GoHighLevel chat, phone and studio AI agents do and write clear instructions for them. She can also set their hours, follow-ups and actions, and check the answers they really give. An agent is switched on only after she says yes.

To get it, she opens https://claude.com/marketplace/plugins/ai-agents-for-gohighlevel and chooses "Add to Claude".